Yesterday Aisha's session on her team's macOS build machine worked. This morning every message fails, and nothing has changed on her laptop. She uses an SSH remote session in Claude Desktop on third-party (3P), where Claude Code runs on the build machine and signs in with AWS credentials kept there, an arrangement available for Linux and macOS hosts in Claude Desktop 20.12914.0 or later.

One cause to check is an expired sign-in. When an AWS or Google sign-in on the host expires, messages fail until the user signs in on the host again. Claude Desktop can't renew it, so Aisha opens a terminal on the build machine and signs in there.

The network matters too. Besides its route to the inference endpoint, the host must reach the hosts that the AWS or Google sign-in itself uses.